# Reading Results in Verifiable React: A Decision Guide

Verifiable React, the todo app in phase 3 of the "How We Claude Code" workshop sample (Anthropic's anthropics/cwc-workshops repository), reports results in a single verdict taxonomy: `PASS | FAIL | BLOCKED | SKIP`. Individual checks are marked `ok`, `fail`, `warn` or `probe`. The dashboard's "Run all" button, an agent calling `window.__verify.runAll()` and CI running `bun run verify` all go through the same `runFixture()` code path. A fixture is a named, reproducible render configuration for a unit, meaning a registered component or feature.

**If the verdict is `BLOCKED`,** the runner could not observe the unit. The sample deliberately keeps this separate from failure.

**If the verdict is `FAIL`,** the meaning is that the unit was observed and was wrong. Bear in mind that the runner also fails when it is in doubt. The README's reasoning is that "a false PASS ships bugs, a false FAIL costs one more look."

**If the failing fixture is `TodoStats/inconsistent-counts`,** the failure is intended. This probe is designed to fail, as proof that the framework catches lies and does not merely confirm truths.

**If you are judging how much a unit's passing results mean,** look at its probes. Fixtures marked `probe: true` are adversarial edge cases, and a unit that has none has only replayed the happy path. For that reason `matrix.test.ts` requires at least one probe fixture in every unit, so a unit that tests only the happy path cannot ship.

**If you need a model for a behavioral probe,** study `todos.feature/whitespace-submit`. It operates at the feature surface by driving the real form with whitespace and asserting that the count did not change.